Lucia split her team's review guidance into pieces: general rules in one main file, which pulls in a separate file of database conventions. On a migration pull request, the general rules were clearly followed, but the database conventions went unmentioned.

She's using Code Review, Claude Code's reviewer for GitHub pull requests. The main file is the root `REVIEW.md`, and the lines in it that name other files to pull in are include lines. Her **Claude Code Review** check run says "include line(s) in the root REVIEW.md were skipped on this review".

The message describes a partial result. The root `REVIEW.md` did apply, but the files named by the skipped lines didn't. Her next step is to check those lines against Code Review's rules for including other files and, if an included file is a skill, its rules for including a skill file.